**Q: My onboarding script for Enterprise Frontier Safeguards on Amazon Bedrock creates the customer's user profile, gets an ID back, and moves straight to the project. An ID means it's ready, doesn't it?**

Not yet. Anthropic has to approve the user profile, and you must wait for that before continuing. Retrieve the profile and look at its Enterprise Frontier Safeguards (EFS) status. With the Anthropic Python SDK:

```python
client = anthropic.Anthropic()

profile = client.user_profiles.retrieve(profile_id)

print(profile.programs)
```

Here `profile_id` is the `uprof_` ID returned at creation. Proceed only when `programs.efs.status` is `active`. In the C# and Go SDKs the same field is spelled `Programs.Efs.Status`. Add that check to your script between creating the profile and creating the end customer's Bedrock project.